**Q: I'm a bench biologist and I've honestly never used an AI tool. I assume the AI Fluency for Scientists course is really meant for the computational people?**

It includes you. AI Fluency for Scientists, a beta course on Claude Academy, is written for working scientists in the life sciences, whether they work at the bench, computationally or in the clinic. No AI experience is needed.

The format suits a first-time user as well. Each lesson runs 2 to 7 minutes, and most lessons are hands-on exercises that you carry out in Claude itself. One early example is a 3-minute lesson in which you open claude.ai, ask Claude questions about its privacy policy, and then check the answers against the policy yourself.